**I'm building a large knowledge base in a Claude project, partly from PDFs and partly from a synced GitHub repo. Does everything count against some file cap?**

Only some of it counts. A classic project in Claude can hold up to 2000 files stored in their original format, such as PDFs and images, so your PDFs use up that allowance. Three kinds of content are left out of the 2000-file count: pasted text, files converted to text, and files synced from Google Drive or GitHub. Your synced GitHub files therefore don't count toward it. The 2000 figure is for classic projects, and the new version of projects has different limits.